An administrator reading the Claude Compliance API feed (`GET /v1/compliance/activities`) can learn which connector a member shared on which artifact and how many distinct calls were approved, but not what those calls were. The record leaves the calls out and keeps only a count. On the `claude_artifact_connector_share_created` activity, the connector (an MCP server) is `mcp_server_id`, the artifact is `claude_artifact_id`, and the count is `approved_call_count`.